Part 0.5 of the corporate-legal cold-start interview, in Anthropic's anthropics/claude-for-legal repository, is module selection and takes 1–2 minutes. It asks which of four practice areas are part of the user's regular work. M&A covers buying, selling, investing or divesting business units. Board & Secretary covers board meeting prep, minutes, resolutions and committee management. Public Company covers SEC reporting, disclosure committee, §16 filings and insider trading. Entity Management covers subsidiary management, registered agents, cap table and annual filings.